Tomás writes an internal dashboard for a travel agency, showing every revision of its booking assistant, a Claude Managed Agents agent on Amazon Bedrock. To get the second batch of results, his first draft counts upward with `page=2` and `page=3`.

That approach misreads the parameter. In the beta List Agent Versions endpoint for Amazon Bedrock, the optional `page` query parameter is a string that holds an opaque pagination cursor, meaning a token that the API issues and the client passes back unchanged. It is not a page number to compute.

Tomás leaves `page` out of his first request, reads the `next_page` value from the response, and sends that value in the following request:

```
GET /anthropic/v1/agents/{agent_id}/versions?page={next_page value}
```

He can combine it with `limit` to set the page size.